A reply from Claude can show up in a Slack channel even though nobody typed `@Claude`. That can happen in a channel Claude has been added to, since it may answer a message when it judges that a reply is warranted. An @-mention is the direct way to get a response. Both behaviors belong to the Claude Slack app used with Claude Tag.